`caching` and `cache_control` do different jobs in the Claude Messages API. On a content block, `cache_control` is a breakpoint marker. On the beta advisor tool, which lets an executor model consult an advisor model, `caching` is an on/off switch for prompt caching of the advisor's transcript and marks no breakpoint. With a value such as `{"type": "ephemeral", "ttl": "5m"}`, caching is on and the server determines where the cache boundaries fall.